Someone who wants Claude to search their company's knowledge can add a plugin from the marketplace on claude.com for that job. The same plugin lets them chat with Glean Assistant, and it lets them find and use whatever skills and connected tools are available to their organization. The listing for this plugin is named Glean.